**Q: I assumed moving from Claude Haiku 4.5 to Claude Haiku 5.5 was just a model change, but now I get 400s. What in my old code could cause that?**

Look for three leftovers, each of which Claude Haiku 5.5 rejects with a 400 on the Claude API. The first is `budget_tokens`; replace it with `thinking: {type: "adaptive"}` plus `output_config.effort`. The second is sampling parameters set to non-default values, which you should remove. The third is assistant prefill, meaning a `messages` array that ends with an assistant turn for the model to continue. End the array with a user turn instead, and use structured outputs for the response format.